`fast_otpm` stands for fast mode output tokens per minute, and its counterpart `fast_itpmca` for fast mode input tokens per minute, cache-aware. Both are limiter types that a workspace sets on a `model_group` through the Set Workspace Rate Limits endpoint of Claude Platform's Rate Limits API. The endpoint accepts them where the list endpoints show them for your organization. Setting workspace rate limits is not available on Claude Platform on AWS.